**Fast mode needs a session to act on**

Only some Slack channels have a Claude Tag session of their own, apart from the per-thread ones. Asking for fast mode at the top level of a channel without one produces `No session is running in this channel.`, and a thread is the place to retry `!fast`. Turning it off in a sessionless thread, such as the reply thread under a top-level confirmation, produces `No session is running here, so there is nothing to switch.` Repeat `@Claude !fast off` at the top level if that's where you turned it on; if not, new thread sessions start at standard speed anyway.